A team estimating spend and throughput for a Claude API application needs to know which features change those numbers. One feature that touches both price and rate limits is the one built around the `thread` field. It accepts `cache_control` on a thread and has an SDK helper provided for each language it covers. Its name is Message Threads.